**Removing stored OAuth credentials without connecting first**

A Model Context Protocol server does not have to be connected for the MCP Inspector web client to clear its saved OAuth credentials. As long as credentials are stored for it, the server's card in the server list carries a **Clear OAuth** button, and the header shows a **Clear OAuth** icon beside **Disconnect**. Either one prompts for confirmation before anything is cleared.